A formative check of 1–3 items on a math standard, whose wrong-answer options (distractors) come from documented misconceptions, is one of the materials that the agent skills in Claude for Teachers can build. It comes with a teacher guide that points from each response to a next step. The skill responsible, published in the GitHub repository anthropics/k12-teacher-skills, is `k12-check-for-understanding`.